Testing new Claude models quickly as they are released, and scaling without managing separate infrastructure, are two operational benefits that software engineer Jin Shao described for the financial platform Brex. In Anthropic's Brex case study, Shao traced the faster development process to the streamlined deployment and monitoring capabilities of Amazon Bedrock, where Brex runs Claude.